**Replies through our Bedrock-style gateway don't arrive as they're generated. Isn't streaming always on in self-hosted Claude Managed Agents?**

Not for every gateway format. With `inference.provider: gateway`, the setting `inference.gateway.streaming` decides whether the server sends the format's streamed call, so that replies arrive as the model produces them. Its default depends on `inference.gateway.format`:

| Format | Streaming default |
| --- | --- |
| `anthropic-messages` | `true` |
| `bedrock-invoke` | `false` |
| `vertex-raw-predict` | `false` |

If your format is `bedrock-invoke`, streaming is off until you turn it on. Set `inference.gateway.streaming` to `true` in the settings file, then restart your servers to apply the change. The setting's environment variable is `CMA_INFERENCE__GATEWAY__STREAMING`.